**Q: How does the Qt video widget in the Zoom plugin's example accept a new frame and get it on screen?**

`QtVideoWidget`, from the Zoom plugin's SDK wrappers guide, is a `QWidget` subclass declared with the `Q_OBJECT` macro. It keeps the latest frame in a `QImage` member named `m_currentFrame` and guards that member with a `QMutex` named `m_mutex`. New frames arrive through `updateFrame`, which does three things in order. It locks the mutex with a `QMutexLocker`, stores the incoming image as the current frame, and calls `update()` to trigger a repaint. The drawing itself happens in the widget's `paintEvent` override.

```cpp
void QtVideoWidget::updateFrame(const QImage& frame) {
    QMutexLocker lock(&m_mutex);
    m_currentFrame = frame;
    update();  // Trigger repaint
}
```